**Message threads do not cache the prompt by themselves**

A message thread is a beta feature of the Claude Messages API, enabled with the `message-threads-2026-08-12` header. It keeps a conversation on the server for a short time, so later requests carry only new messages and the previous response `id`. Storing the conversation is separate from prompt caching: a thread does not cache the prompt for you. Caching follows the same rules as on a request with no `thread` parameter, which means the developer decides where the `cache_control` breakpoints go.